**Custom retention settings do not carry over to the Google extension**

An organization that has configured its own data retention settings should know that they do not apply to Claude sessions in Docs, Sheets, and Slides. There, Anthropic removes inputs and outputs from its systems within 30 days. The help article "How long do you store my organization's data?" describes the exceptions to that window. This is how retention works for the Claude for Google Workspace beta.